An IT administrator, Sofia, is asked to support the legal team's new product review tool. She needs to know which workplace systems it is set up to reach and what hooking up the ticket system would gain the lawyers.

The Product Counsel Plugin in Anthropic's claude-for-legal repository ships with five connectors configured in `.mcp.json`:

- **Slack** searches messages, reads channels and finds discussions.
- **Google Drive** searches, reads and fetches documents.
- **Linear** covers issue tracking and project management.
- **Atlassian** covers Jira issues and Confluence pages.
- **Asana** covers tasks and project tracking.

Connecting a tracker enables three things. The cold-start interview, which is the plugin's setup step, pulls launch history. The launch-review skill pulls ticket context. The scheduled launch-watcher agent monitors the calendar of upcoming launches.